`inline` registration is the alternative to `discovery` mode for a SPIFFE federation issuer in Anthropic's Workload Identity Federation. Rather than having Anthropic read an OIDC discovery document at a public HTTPS URL, you export the trust domain's JSON Web Key Set (JWKS) and register it directly with the federation issuer. The `iss` claim on the workloads' JWT-SVIDs (signed identity tokens) must still be set to the value registered as the issuer's `issuer_url`.